# Timeline of one run: from shell prompt to closing summary

This timeline follows Anthropic's Python orchestration mode example for the Claude API, running `claude-opus-5-6` at effort `xhigh`. Orchestration mode is a session switch, toggled with mid-conversation system messages (model and platform support varies), that makes parallel subagents the default for substantive work.

**Launch.** A developer opens a shell at a repository's root and types `python orchestration_mode.py` with no argument. The starting directory becomes the agents' workspace. Their bash commands are unsandboxed, so the location has to be safe to expose.

**Task selection.** The main block runs:

```python
if __name__ == "__main__":
    task = (
        sys.argv[1]
        if len(sys.argv) > 1
        else "Explore the current directory, then give a thorough review: what it does, "
        "code-quality issues, and concrete improvements."
    )
    agent = ModeAgent(MODEL)
    print(agent.turn(task))
    agent.set_mode(False)
    print(agent.turn("Briefly summarize what you found above, no fan-out needed."))
```

Because no argument was given, the default review prompt is chosen. `ModeAgent`, the example's agent loop, starts with `mode_on` set to `True`.

**First turn, mode on.** A review is substantive, so the expected opening move is a few scouting bash commands. The model then dispatches the Workflow tool, which launches the subagents, without being prompted to. Two progress lines appear on stderr, produced by these statements:

```python
print(f"[workflow] fanning out {len(subtasks)} agents", file=sys.stderr)
print(f"[workflow] verifying {len(results)} results", file=sys.stderr)
```

Once the reports return, the model synthesizes them into its final answer, which is printed.

**Switch.** `set_mode(False)` is called on the same object, so the history is kept. It sends nothing yet and only marks an exit notice as pending.

**Second turn, mode off.** The summary request goes out, followed by the exit notice as a system message. The printed reply ends a run that has exercised both states in order.